Chronologies, hold notices, histories and privilege logs are kept in per-matter files, while the matter ledger is `_log.yaml`. Alongside these sit a work-product archive and a practice profile covering risk calibration, privilege conventions and house style. A user's role, risk calibration or case theory, dispute landscape or production setup, and house conventions go into a plain-text file that is read every time, and any answer can be revised afterward. This is how the `/cold-start-interview` orientation describes Anthropic's litigation-legal plugin.